Developers who keep a repository in Jujutsu or Sapling got a search and autocomplete change on March 27, 2026: Claude Code's Grep tool and its file autocomplete no longer walked into the metadata those version control systems store. Version 2.1.86 achieved this by extending the lists of excluded VCS directories with two entries, `.jj` for Jujutsu and `.sl` for Sapling.